An agent that migrates product listings for an online furniture shop seems stuck. The developer can't tell whether it is busy with a slow step, finished, or waiting on a person.

Because the agent runs in a Claude Managed Agents session, he can attach with the ant CLI (version 1.32.0 or later):

```bash
ant beta:sessions connect sesn_011CZkZAtmR3yMPDzynEDxu7
```

The terminal view displays messages and tool calls live, and gives each tool call's duration and outcome, which helps him spot a slow or failed call. A status bar reports the session's state: running, idle, or waiting for his approval. If the bar says it is waiting, a tool call needs his decision.

One case limits what he can do. When the session is `terminated` or deleted, the view is read-only, so he cannot send messages from it.